**Q: Moving an MCP-backed feature from the Messages API over to Managed Agents. Does the server token travel along with the server config like it does now?**

No, the two products place secrets differently. With the MCP connector (beta) in the Claude Messages API, every request carries an `mcp_servers` array, and a server's optional OAuth token sits in that server's `authorization_token` field, next to its URL. In Managed Agents, you declare the Model Context Protocol (MCP) servers on the agent itself, but the credentials arrive per session: each session references a vault that supplies them. The result is an agent definition with no secrets in it. When you migrate, move the server declaration to the agent and let each session point at a vault for the credentials.